Lena, a network engineer at a furniture manufacturer, is drawing up a summary of how each cloud environment connects outward, and she needs to know what kinds of policy she might find. The `anthropic_beta_environments` data source in the Anthropic Terraform provider exposes this under `items.config.cloud.networking`, the network configuration policy of an Anthropic Cloud environment.

There are two network policy types, `limited` and `unrestricted`. The `limited` type carries three read-only attributes: `allowed_hosts`, a list of domains the container can reach; `allow_mcp_servers`, a Boolean covering MCP server endpoints configured on the agent; and `allow_package_managers`, a Boolean covering public package registries. The `unrestricted` schema lists no attributes, so Lena has no fields to record under it.

```hcl
output "first_network_policy" {
  value = data.anthropic_beta_environments.all.items[0].config.cloud.networking
}
```

This example assumes the first environment is a cloud one.